The class-based `addTool()` method on the beta `MessageCreateParams` builder in the Anthropic Java SDK validates by default. The SDK derives a JSON schema from the tool class, and `addTool()` checks it locally. Anything the check disallows, such as `minimum` or a `Map` field, causes an `IllegalArgumentException`. The tool class below triggers it.

```java
import com.anthropic.models.beta.messages.MessageCreateParams;
import java.util.Map;

static class SetLabels {
    public Map<String, String> labels;
}

MessageCreateParams.builder().addTool(SetLabels.class); // throws IllegalArgumentException
```